**Onboarding lesson: arriving in the Verification Portal as the right person, in the right organization**

New administrators often ask where a cloud account link begins. It begins with three questions that have nothing to do with the cloud yet. The Verification Portal is the Anthropic site where an AWS account, Google Cloud project or Azure subscription is linked to an Anthropic organization.

**How do you get in?** Most people sign in at https://portal.anthropic.com. People who reach the Claude Console through AWS or Google Cloud take another path: they click **Open Verification Portal** on the Console's Grants or Programs page. A company with no Anthropic organization creates a free account in the portal and selects **Company or organization**.

**Are you allowed to link?** You need to be an Admin in the Claude Console, or an Owner or Primary Owner on a Claude Team or Claude Enterprise plan. When other organizations are linked to yours in the portal, you need such a role in each of them.

**Which organization should be active?** Look at the bottom of the portal's sidebar for the current organization's name, and click it to pick another. A link made for a program comes from the organization that has the program or is applying for it. A link made to send user profile IDs comes from the organization that creates the user profiles. When both purposes apply and point to two organizations, the account team decides with you, so ask them.

One warning applies to companies that offer Enterprise Frontier Safeguards (EFS) to customers. Until the internal organization is linked to the customer-serving one, do not open the portal from the internal organization and do not switch to it. Either action can block the link.